Corrupted text keeps showing up in the strip beneath Tomasz's Claude Code prompt. He is a data engineer, and his workaround has been to quit and relaunch whenever the strip turns unreadable.

The strip is his custom status line, a bar showing the output of a shell script that receives JSON session data on stdin. His script prints ANSI colors and OSC 8 links, and such complex escape sequences can occasionally garble when they overlap with other UI updates. The suggested fix for corrupted text is to simplify the script to plain text output. This Bash script prints only the folder name and model, with no escape codes:

```bash
#!/usr/bin/env bash
input=$(cat)
cwd=$(echo "$input" | grep -o '"cwd":"[^"]*"' | cut -d'"' -f4)
model=$(echo "$input" | grep -o '"display_name":"[^"]*"' | cut -d'"' -f4)
dirname="${cwd##*[/\\]}"
echo "$dirname [$model]"
```

It also prints a single line, and single-line plain text is less prone to rendering issues than multi-line output with escape codes.